**Pull request description: limit the model picker to choices that work on all platforms**

**Context.** Our internal console lets engineers start Claude Managed Agents sessions with async tools, the beta feature that lets the agent answer messages and continue working during long tool calls. The console can target any of the three platforms that offer async tools through the Managed Agents API. All three have Beta status: the Claude API (14 models), Claude Models on Google Cloud (Anthropic managed) (the same 14), and Claude Platform on AWS (11).

**Problem.** The "portable" preset promises one model that stays the same on every target, yet its dropdown was filled from the 14-model list. An engineer could select a Claude Mythos model, which isn't listed for async tools on Claude Platform on AWS.

**Change.** The preset now draws from the AWS list. These are the display labels:

```text
Claude Haiku 5.5
Claude Sonnet 5
Claude Sonnet 5.5
Claude Sonnet 5.6
Claude Opus 4.8
Claude Opus 5
Claude Opus 5.5
Claude Opus 5.6
Claude Fable 5
Claude Fable 5.1
Claude Fable 5.2
```

**Why this list is enough.** Every model that Claude Platform on AWS lists for async tools also appears on the list shared by the Claude API and Google Cloud. Any of these 11 Haiku, Sonnet, Opus or Fable models is therefore listed on all three targets.

**Not changed.** The presets that target only the Claude API or only Claude Models on Google Cloud (Anthropic managed) keep all 14 options, Mythos models included.